**Q: I've seen plenty of ERPs where the "actual" job hours are really just standards posted at completion. How does Claude for Manufacturing keep those from feeding quotes as if someone had clocked them?**

The plugin's custom-connector skill requires two things to be established before labour hours are offered to the `quote-build` skill as actuals. One is whether the hours are measured (clock-in, MES) or are posted standards backflushed on completion. The other is which system is the source of record. Until that is confirmed, the hours are mapped with `actuals_confidence` low and `confidence_reason` set to "hours basis unconfirmed: measured or backflushed not known". Discovery and mapping continue in the meantime, with the confirmation named as the prerequisite.